**Is `error.type` all I get from an error event in a Claude API stream? PHP here, but colleagues use other SDKs.**

An error event can also include an error code, a more specific value than `error.type`. In PHP you read it with `getErrorCode()`. Your colleagues use `error_code` in Python, `errorCode` in TypeScript, `ErrorCode` in C# and `errorCode().orElse(null)` in Java. Compare what you read with the code you want to handle, for instance `"enforced_spend_limit_reached"` for the monthly spend cap. Ruby compares with a symbol, `:enforced_spend_limit_reached`, in place of the string. This comparison is needed because a branch for the code's own class doesn't catch an error event. Allow for events that carry no code.